"Does this prove RH?" is a check in the math-olympiad skill, part of the math-olympiad plugin in Anthropic's anthropics/claude-plugins-official repository. RH stands for the Riemann hypothesis, a famous open problem about the zeta function ζ. The check takes the theorem a solver claims to have proved and specializes it to ζ. If that specialization is a famous open problem, the skill concludes that the proof has a gap. The skill calls this its most reliable red flag.